**The `is_write` attribute of `builtin_m365_call`**

`is_write` appears on the `builtin_m365_call` audit event that Claude Desktop on 3P records for approved calls to the local Microsoft 365 connector. It is `false` when the app confirms that the tool only reads, and `true` in every other case. A value of `true` therefore doesn't prove that a write happened. To classify calls, compare the event's `m365_tool` attribute (the tool's name) with the connector's read and search tools, and count any other tool as a write.